The internal-investigation skill, part of the employment-legal plugin in Anthropic's claude-for-legal GitHub repository, handles the opening of a new matter in Mode 1. In Step 2 of that mode, after intake, it tells Claude to create the matter directory and three YAML files inside it:

```
~/.claude/plugins/config/claude-for-legal/employment-legal/investigation-[matter-slug]/log.yaml
~/.claude/plugins/config/claude-for-legal/employment-legal/investigation-[matter-slug]/sources-checklist.yaml
~/.claude/plugins/config/claude-for-legal/employment-legal/investigation-[matter-slug]/documents-reviewed.yaml
```

The placeholder `[matter-slug]` stands for the matter's slug. The skill also says that any doubt about whether privilege applies should be resolved by the attorney before investigation files are created.